An upstream MCP server has to be reachable over IPv4 for an MCP tunnel on Claude Platform (research preview) to reach it, because no other IP version is supported when the proxy dials upstream. The tunnel network requirements list an egress range as well, but it covers traffic from cloudflared to the tunnel edge, which is a separate leg of the path. The IPv4-only limit applies to the proxy-to-upstream connection.